`classify_support_request(ticket_contents)` is a Python function that builds a ticket routing prompt for Claude. It takes the text of one support ticket and creates an f-string named `classification_prompt`, in which the ticket text is placed between `<request>` XML tags. This shortened version shows only the opening of the prompt:

```python
def classify_support_request(ticket_contents):
    classification_prompt = f"""You will be acting as a customer support ticket classification system.

        Here is the customer support request you need to classify:

        <request>{ticket_contents}</request>
        """
```